`thinking.block_binding.prefix_mismatch_behavior`, set to `"drop_block"`, drops thinking blocks that fail the prefix check and avoids the 400 error. It is in beta and needs the `thinking-binding-controls-2026-08-01` header.

```json
{
  "thinking": {
    "type": "adaptive",
    "block_binding": {"prefix_mismatch_behavior": "drop_block"}
  }
}
```

It matters for the beta advisor tool. Moving the executor to Claude Fable 5.2 or Claude Mythos 5.2 requires setting the advisor's `model` to `claude-fable-5-2` or `claude-mythos-5-2` in the same change. That edits `tools`, so resent earlier thinking blocks fail the check, which tests whether anything before them changed. Prefer new conversations, since dropping blocks can raise output tokens.